Connectors and MCP servers host tools that Claude can call, and a Claude Enterprise organization using Inference hooks sees those calls at its AI security server before returning an allow or deny verdict. The server's location is sometimes reported as scheme, host and non-default port in `tool_info.origin`, which may be a private or local address such as `localhost`. Sometimes it isn't reported, and that absence should be read as unknown rather than safe. A tool on a server Anthropic knows of, vetted or not, is labeled with `tool_info.type` set to `"third_party"`.